Compliance teams that want a record of what was said in Claude's browser sessions have had a way to get it since September 18, 2026. On that date, Anthropic's changelog published a beta entry titled "Compliance teams can now get transcripts of Claude in Chrome sessions." The transcripts are available to Claude Enterprise organizations, and they come from the local session endpoints of the Compliance API.